A store that wants a tested agent on Claude has to create the agent, extend it flow by flow, and evaluate it, and it may also have an older agent to bring in line. Claude for commerce, an open-source blueprint, gives each of those jobs one command in its Claude Code plugin:

```
/scaffold-commerce-agent
/add-commerce-flow
/author-commerce-evals
/review-commerce-agent
```

In that order, they handle scaffolding, adding a single flow, building the eval suite, and reviewing an agent already in use against the reference implementation. These four are the plugin's full command set.